**Can old memory text be removed without losing the audit trail?**

Yes. Claude Managed Agents (beta) can strip the text from a past snapshot in a memory store and still show who made that change and at what time. The actor and the timestamps stay on the record afterward, so the history keeps its entry. This also works on an archived store. The operation is RedactMemoryVersion, which needs the store's ID and the snapshot's version ID:

```http
POST /v1/memory_stores/{memory_store_id}/memory_versions/{version_id}/redact
```

Like other memory store calls, it uses the `agent-memory-2026-07-22` beta header and must not also carry `managed-agents-2026-04-01`, a combination that fails with 400.